**Standard and non-standard codes in a callback handler**

A callback handler built around RFC 6749, the OAuth 2.0 standard, will recognize almost every error that the Claude Platform OAuth beta sends to a redirect URI. A person who declines, or who can't approve the request, produces `access_denied`. A processing failure at `auth.claude.com` produces `server_error`, after which your app should invite the person to make another attempt. Only one code falls outside the standard and needs its own branch: `user_profile_already_linked`.